# Checklist: giving a Claude Managed Agents session an advisor

An advisor is a higher-intelligence model that a working model can ask for strategic guidance. Use these checks when you add one to an agent on the Claude API, where the feature is in beta.

**1. Confirm model support.** On the Claude API, Managed Agents lists the same models as the Messages API: Claude Haiku 4.5 and 5.5; Claude Sonnet 4.6, 5, 5.5 and 5.6; Claude Opus 4.6, 4.7, 4.8, 5, 5.5 and 5.6; Claude Fable 5, 5.1 and 5.2; Claude Mythos 5, 5.1 and 5.2; and Claude Mythos Preview.

**2. Edit the agent, and leave tool definitions alone.** The setting goes in the agent's `multiagent` block. Replace the dots with your advisor model:

```
"advisor": {"type": "enabled", "model": ...}
```

**3. Know who asks for advice.** With the setting in place, the session's primary thread is able to consult the advisor mid-turn.

**4. Strip options borrowed from Messages API examples.** The Messages API tool of type `advisor_20260301` takes `max_uses`, `max_tokens` and caching options. The Managed Agents `advisor` setting takes none of the three, so a plan that depends on them can't be expressed here.

**5. Read advice from the event stream.** A handler that searches a response for `advisor_tool_result` blocks is written for the Messages API. In Managed Agents, the advice is delivered as thread events on the session's event stream, and any display or logging code has to listen there.